Email invitations outside your organization is a setting for Claude artifacts on Team and Enterprise plans, located in Organization settings > Artifacts. With it on, users can invite specific people from outside the organization to an artifact by email. Each invited person signs in to Claude using the address that received the invitation. This setting is independent of External sharing, which covers sharing with anyone who has the link, so enabling either one leaves the other as it was.